Out of sixty replayed chats from a city-council minutes summarizer, one now loses its reasoning earlier than it did before the latest patch. A teammate pastes it into the review and votes to roll back.

The summarizer runs on Claude Opus 5.5, where preserved thinking applies: the Claude API invalidates `thinking` blocks that come after an edit to the `system` prompt, `tools` or earlier messages. In this migration, the unit for a keep-or-revert decision is the slice, the whole set of replayed conversations. A swing in one conversation is never grounds for reverting a fix, and a single conversation that improved is never grounds for keeping one. The reviewers look instead at all sixty, comparing the share of conversations with a break and the first-break turn against the previously kept state.